**Q: Management wants a failover plan for the MCP tunnel we use with Claude Enterprise. Do we register a second tunnel as a standby?**

You can get failover from the tunnel you already have. One Claude Enterprise MCP tunnel can run on several clusters or hosts, and each of them carries a separate install of the tunnel stack. If one cluster or host stops, the tunnel keeps serving through the installs that remain.

The same mechanism covers a migration: add an install in the new location, then remove the old one.

Plan around two constraints. All installs together may run at most three tunnel clients (one per Helm pod or Docker Compose host), and every install needs the same routes, because a request can arrive at any of them.